"Who looks after this one, and is it even the current release?" A platform engineer at a regional telecom asks in three chat channels after finding an unfamiliar set of Claude instructions named for outage notices. The answers take two days to arrive and contradict each other.

Such instruction sets are Agent Skills, directories containing `SKILL.md` and any bundled files. An enterprise should maintain an internal registry with an entry for each Skill. Three of its fields would have answered the engineer directly:

- **Purpose:** the workflow that the Skill supports
- **Owner:** the team or individual responsible for maintenance
- **Version:** the version currently deployed

The registry is something the telecom keeps itself. A good moment to write the entry is deployment: after uploading through the Skills API, document the Skill's purpose, owner and version in the registry.